A call that would ordinarily arrive at your `canUseTool` approval callback during planning can be denied by Claude Code instead. In the Claude Agent SDK, this is possible in the sessions that change on February 16, 2027, when the session was previously in the mode that turns permission prompts into denials. The transition involved is a switch from `dontAsk` mode into `plan` mode.